**"System prompts only go at the top." Is that still true for Claude?**

*A colleague insists the Claude Messages API accepts only `user` and `assistant` entries in `messages`. I need to hand Claude a new rule at turn 20. Is he right?*

He's out of date for supported models such as `claude-opus-5-6`, `claude-sonnet-5-6` and `claude-opus-4-8`. These accept a mid-conversation system message: an entry in `messages` whose `role` is `"system"`. Its `content` takes the same forms as a `user` or `assistant` turn, either a plain string or content blocks. The instruction takes effect at that position and governs the conversation from there onward.

```json
[
  { "role": "user", "content": "Write the query for the monthly report." },
  { "role": "system", "content": "From now on, write all SQL as parameterized queries." }
]
```

On a model without support, use the top-level `system` field or migrate to a supported model.